**The `claude-<uid>` temp directory in Claude Code**

`claude-<uid>` is the private temp directory that Claude Code creates at startup on macOS and Linux, for example `/tmp/claude-501`. It goes under the system temp directory, or under the location set in the `CLAUDE_CODE_TMPDIR` override. Two situations stop startup: the directory can't be created, or something already at that path fails Claude Code's safety checks. In both, Claude Code writes the failure to stderr and exits with code 1 without starting the session.